**Four Claude workflows at N26, compared**

Anthropic's customer story about the digital bank N26 describes several places where the bank put the AI assistant Claude to work. They differ in what Claude receives and in what it hands on. The story does not identify the model version behind each one.

| Workflow | Material involved | What Claude does |
|---|---|---|
| Customer conversations | Thousands of daily conversations | Analyzes them, summarizes interactions and identifies trends to help improve service quality |
| Chargeback requests | Documentation and claims | Translates the documentation, analyzes claims and recommends decisions on complex cases with multiple verification requirements |
| Physical claim letters | Incoming letters | Classifies the documents and initiates appropriate actions within the relevant teams |
| Financial crime analysis | Customer data | Synthesizes the data, recommends actions and auto-drafts investigation reports for analysts |

The conversation work has a visible side and a hidden side. Customers deal with N26's virtual assistant, which gives instant support in five languages around the clock. The analysis of conversations happens behind the scenes.

In two workflows the output includes a recommendation. For chargebacks, which are requests to reverse a payment, Claude recommends a decision. For financial crime it recommends actions, and its role is described as assisting the analysts, for whom it also drafts reports. With claim letters the description is different: Claude initiates actions within the teams concerned.

The chargeback workflow comes with a comment from the bank. Carolina Tavares, Lead Product Manager at N26, said: "Claude was able to identify some details that the human eye missed."